The request path of a connector on a Claude Enterprise MCP tunnel has five checkpoints, examined in this order when adding the connector fails or no tools appear:

1. The tunnel client is connected.
2. The connector's organization lists the tunnel under **Tunnels**.
3. The tunnel has a certificate.
4. The connector URL's subdomain matches a route in each install.
5. The connector URL includes the MCP server's path, such as `/mcp`.

The checks show where the request stops.